**`created_by_actor_id`**

`created_by_actor_id` is a field of the `BetaServiceAccountWorkspaceMember` object, which the beta Claude API method Add Workspace To Service Account returns to describe a service account's membership in a workspace. The field holds the tagged ID of the actor who created that membership, written as `user_...` or `svac_...`. Its type is string or null, so code that reads it should handle a null value.